Knowledge of how Claude's thinking blocks, summaries and signatures behave, and of how thinking is billed, carries over unchanged when a Messages API request to Claude Haiku 4.5 adds a fixed thinking budget. No separate rule set applies to those four things. The reason is that the budgeted mode, the deprecated feature named extended thinking (`thinking.type: "enabled"` with `budget_tokens`), is one special case within thinking as a whole.